**Registering a mod's agent from the copy that stays loaded**

Every reload of a Claude Code mod loads a new copy of its hooks module, and `$.agent.register` is refused when the call comes from the old copy, with `the hooks module that made the call is no longer loaded (it was reloaded or removed)`. Avoiding this takes a hook that reruns in every fresh copy following a reload. That hook is `session.start`, so put the `$.agent.register` call inside it.